Microsoft Entra gives managed identities a `sub` value that is a canonical GUID of fixed length, 36 characters. A prefix spelling out the whole object ID therefore fits one subject and no other. Do not assume the same for every identity provider, since the guarantee rests on how Entra formats subjects rather than on prefix matching itself. In Claude API Workload Identity Federation, the federation rule field that performs this match is `subject_prefix`, which may supplement or replace the `claims` map.

```json
"match": {
  "audience": "<APP_ID>",
  "subject_prefix": "<FULL_OBJECT_ID>"
}
```